# Design note: a credential inventory fed by Compliance API activities

**Goal.** Keep an internal table of changes to MCP tunnels, org services and keys, populated from `GET /v1/compliance/activities` with an `activity_types[]` filter.

**Tunnels.** A row opens on `tunnel_created` and closes on `tunnel_archived`. Three kinds of credential material get separate columns:

- Inner-TLS CA certificates, tracked by `tunnel_certificate_added` and `tunnel_certificate_revoked`.
- Access tokens for MCP tunnels, tracked by `tunnel_token_minted` on creation and `tunnel_token_revoked` on revocation.
- The tunnel's Cloudflare connector secret, tracked by `tunnel_token_revealed` when it is revealed to the caller and `tunnel_token_rotated` when it is rotated.

All four token types share the `tunnel_token_` prefix, but their descriptions split between access tokens and the connector secret, so the importer maps them by full name.

**Rotation handling.** In a `tunnel_token_rotated` activity, `tunnel_token_id` identifies the newly issued token. Rotation invalidates the previous token, and the activity does not carry that token's id. The importer stores `tunnel_token_id` as the current token and marks whatever the table held before as invalid.

**Services and keys.** `service_created` is logged when an org service is explicitly created, and `service_deleted` when one is deleted. Org service keys produce `service_key_created` and `service_key_revoked`. For scoped API keys, `scoped_api_key_deleted` removes the row. `scoped_api_key_updated` means either a rename or a change of activation state, so the type name alone does not tell the importer which one happened.

**Paging.** The importer passes each response's `last_id` as `after_id`, treats that cursor as an opaque string, and stops when `has_more` is `false`.